Retry logic for the Compliance API's Security posture results endpoint has to tell two server-side failures apart. Temporary failures call for exponential backoff, and they arrive as a 504 `timeout_error` or as a 503 without an `error_code`. A failure to produce the result calls for waiting out `retry-after` before retrying, plus a single contact with Anthropic support if the same organization keeps failing on later runs. That case is a 503 `overloaded_error` whose `error.details.error_code` is `posture_evaluation_failed`.